**The Financial Advisors Plugin: Purpose, Data and Uses**

Financial Advisors is a plugin on the Claude marketplace, listed at claude.com/marketplace/plugins/financial-advisors. Its listing describes it as a way for advisors to get ready for client meetings, take care of follow-up, and assemble briefs out of the tools they already use. The plugin works with both Claude and Claude Code.

Three kinds of systems supply the plugin's data: the advisor's custodian (the institution that holds client assets), the advisor's CRM (the customer relationship management system that keeps client records), and the advisor's planning platforms. According to the listing, the plugin uses data from these systems to prepare for client meetings, draft follow-ups, review portfolios for rebalancing, build estate and tax briefs, and run compliance checks.

Those tasks correspond to six named uses. Two of them surround a client meeting: Pre-Meeting Prep comes before it and Post-Meeting Follow-Up comes after it. Portfolio Rebalance Review is the use concerned with portfolios. Estate Brief and Tax Brief are the two uses that produce briefs, one on estate matters and one on tax. Compliance Check is the sixth.

The general description and the list of uses line up closely. Meeting preparation, follow-up drafting, portfolio review and compliance checking each have one named use, while the building of estate and tax briefs is divided into two. Each of the six uses is illustrated in the listing by an example prompt, a plain-language request that an advisor could make.